**Enterprise Grid shared channels and the inheritance check**

A channel shared across an Enterprise Grid is an exception to the usual check before removal in the Claude Tag API (beta, Claude Enterprise organizations only). That check reads the `enabled` setting of the channel's Slack workspace to see whether removal would turn Claude back on, and it isn't enough for a shared channel. If Claude must stay off in such a channel, keep the channel in Claude Tag and limit Claude in it.